Short-lived access tokens are what CLI sign-in, Workload Identity Federation and App Attest have in common on the Claude API. Each of the three hands your code a token that is valid for one workspace in your organization. None of them involves a key, so you have nothing to create, copy or rotate. The fourth method, the Developer API key, differs: it is a secret that you create and send with each request.